Nobody at a lawn-care scheduling company has time to check Claude's ticket assignments one by one. The help desk software does log two events, though: a ticket handed to a different queue, and a ticket passed up to a senior agent.

Those logs yield two success criteria for a Claude ticket router. The rerouting rate shows how often tickets must be reassigned after initial routing, and a lower rate suggests that the first assignment was more accurate. The escalation rate shows how often tickets go to higher tiers of support, and a lower rate often indicates the same thing.

The targets differ. Rerouting should stay below 10 percent, and top-performing systems reach 5 percent or less. Escalation should stay below 20 percent, with best-in-class systems at 10 percent or less. Out of 1,000 tickets, the company wants fewer than 100 reassigned and fewer than 200 escalated.